A records clerk at an acquired company supplies decades-old scanned supply contracts. On one, the heading "Assignment" is legible but the paragraph below it came through as garbled characters. The lawyer relying on the grid asks what that cell will show.

Under the tabular-review skill of the corporate-legal plugin (Anthropic's claude-for-legal repository), a sub-agent that cannot locate and copy the exact text sets the state to `needs_review`, meaning a human must make the call, and leaves `value` null. Its `notes` must contain:

```
quote_unavailable: <reason>
```

The cases listed are a truncated document, OCR garbage, a provision implied but not written, and a section heading visible with its body not loaded. The skill says it is never acceptable to set `state: answered` with a composed or reconstructed quote, so the garbled paragraph is not to be filled in.